Lena builds mobile apps and wrote a hook for her Claude Code plugin. It isn't doing its job, yet she sees no error message to work from.

The plugin-dev toolkit in anthropics/claude-plugins-official treats this as a common issue, a hook that fails silently. The README for its hook-development scripts names three checks. Exit codes come first: a hook script's exit code should be 0 or 2. Next, errors must go to stderr, the standard error stream, which in a shell script means redirecting them with `>&2`. Last, the structure of the JSON the hook outputs should be validated.

Lena can cover two of these with `test-hook.sh`, which shows exit codes with their meanings and validates output JSON:

```bash
./test-hook.sh -v my-hook.sh test-input.json
```

For the remaining one, `hook-linter.sh` checks that error output goes to stderr.